**Q: Resent once, same `schema_enforcement_failed`. Bump retries to five?**

More retries are the wrong next step. On Claude Opus 5.6 and Claude Sonnet 5.6, that stop reason means the structured output never matched your JSON schema, and a second failure is the signal to compare the prompt with the schema. Check that both ask for the same keys and values. A prompt that asks for a `rating` of "mixed" conflicts with a schema whose `enum` lists only "positive" and "negative", for example.

If the two agree, look at the input. Resending rarely helps when the input lacks a required value or is a case the schema can't express. Log that request or pass it to a person.